**Terminal lab: trying JSON outputs with `ant`**

This exercise uses the `ant` CLI to get a schema-shaped answer from Claude. JSON outputs are the structured outputs feature of the Claude API that sets the format of Claude's response.

**Step 1: send a YAML body.** `ant messages create` reads the request from a heredoc. Beside `model`, `max_tokens` and `messages`, the body has `output_config`, then `format`, which holds `type: json_schema` and the `schema`.

```bash
ant messages create <<'YAML'
model: claude-opus-5-6
max_tokens: 1024
messages:
  - role: user
    content: >-
      Extract the event: the design review is in Room 4
      and attendance is optional.
output_config:
  format:
    type: json_schema
    schema:
      type: object
      properties:
        event: {type: string}
        room: {type: string}
        optional: {type: boolean}
      required: [event, room, optional]
      additionalProperties: false
YAML
```

The JSON comes back in the response's text content block.

**Step 2: swap the model.** These IDs support structured outputs, so any of them can go on the `model` line: `claude-haiku-4-5-20251001`, `claude-haiku-5-5`, `claude-sonnet-4-6`, `claude-sonnet-5`, `claude-sonnet-5-5`, `claude-sonnet-5-6`, `claude-opus-4-5-20251101`, `claude-opus-4-6`, `claude-opus-4-7`, `claude-opus-4-8`, `claude-opus-5`, `claude-opus-5-5`, `claude-opus-5-6`, `claude-mythos-preview`, `claude-mythos-5`, `claude-mythos-5-1`, `claude-mythos-5-2`, `claude-fable-5`, `claude-fable-5-1` and `claude-fable-5-2`. For Claude 5.5 and earlier models, separate structured outputs guidance applies.

**Step 3: reuse the sign-in with cURL.** The same request can go to `https://api.anthropic.com/v1/messages` as JSON, authenticated by the access token from the CLI sign-in. It carries these headers:

```bash
-H "content-type: application/json" \
-H "Authorization: Bearer $(ant auth print-credentials --access-token)" \
-H "anthropic-version: 2026-10-21"
```

**Step 4: plan for automation.** When the request moves into a workload such as a CI job, the token comes from Workload Identity Federation and not from a CLI sign-in. A Developer API key, for those who have one, can be sent in place of the token.